`Mail.Read.Shared` is the permission that lets the Microsoft 365 connector for Claude search shared mailboxes for a work or school account. It covers mailboxes the user has been granted delegate access to in Microsoft 365, whether through full access or folder-level delegation. Shared mailbox access is read-only. The connector's email search has a gap: it does not reach a user's separate Online Archive mailbox, also called the In-Place Archive.